**Briefing for Enterprise Security Leads: Claude Security**

**Subject.** Claude Security is Anthropic's product for finding vulnerabilities in code and proposing patches. Anthropic presents it under the description "Built for security teams, used by Anthropic," stating both who it is meant for and that the company uses it too.

**Model.** For all Enterprise customers, Claude Security scans now run on Claude Mythos 5.1. Anthropic calls this its most cyber-capable model. Direct access to the model is not a prerequisite. In Anthropic's words, "You get Mythos-quality vulnerability findings without needing direct access to the model."

**Turning it on.** Admins can enable Claude Security in the admin console. The setup steps are in a getting started guide.

**Fit with existing tools.** Anthropic says Claude Security is built to feed into the tools a team already uses. Findings can leave the product by two routes:

- Webhooks send them to Slack, Jira, or any ticketing system.
- Exports produce CSV or Markdown files for tracking and audit.

**Triage record.** Triage is the work of deciding how to handle each finding, including whether to dismiss it. When a dismissal is documented in Claude Security, it carries forward. Anthropic says that, as a result, triage decisions made in the product remain visible wherever the team does its work.